# Decision guide: should this PDF go in the viewer?

The `/pdf-viewer:open` command belongs to the PDF Viewer plugin in Anthropic's repository anthropics/knowledge-work-plugins. It opens a PDF in a live interactive viewer and accepts an optional `[path-or-url]` argument. Two questions settle whether it fits a task.

**1. Does the user need to see the document?**

If the user wants the pages in front of them, `/pdf-viewer:open` is the intended route, since it is meant for looking at a document rather than merely pulling out its text.

If the user wants only a summary or the extracted text, the viewer should stay closed. The command's own instructions tell Claude to apply its native Read tool to the PDF path in that case, because the viewer is for interactive, visual workflows.

**2. Where does the PDF come from?**

The command lists three supported kinds of source:

- A local file works, whether it is given as a path or dragged and dropped into the working directory.
- An arXiv link works.
- Any direct HTTPS PDF URL works, on one condition: the address has to be the PDF link itself, not a landing page.

Take a user who has a report on a website and wants to look through its pages with Claude. The first question points to the viewer. The second question means checking the address: if it leads to a landing page for the report, the user should supply the link to the PDF instead. A user who wants the same report condensed into a few paragraphs stops at the first question, where the Read tool applies.